# Test plan for a function that reads a one-letter answer

The function under test takes a Messages API response from `claude-opus-5-6`, obtained through the Python SDK, and returns a multiple-choice letter.

```python
def read_letter(message):
    answer = next(
        (block.text.strip() for block in message.content if block.type == "text"), None
    )
    if answer not in ("A", "B", "C"):
        raise ValueError(f"Unexpected answer: {answer}")
    return answer
```

**Passing cases**

1. *A `thinking` block, then a `text` block.* `claude-opus-5-6` has thinking on by default, so the letter can be the second item in `content`.
2. *A `text` block alone.* `claude-opus-5-6` might skip thinking on an easy question, which puts the letter first. Cases 1 and 2 together catch any code that indexes `content` by position instead of filtering on `type`.
3. *A letter surrounded by whitespace.* The `strip()` call removes it.

If the application also uses a Claude 4.6 or later model with thinking off by default, cover case 1 for it too. Such a model uses thinking once the request sends `thinking: {"type": "adaptive"}`.

**Failing cases**

Each must raise `ValueError`, and the caller then chooses its action from `stop_reason`, the field that says why the response ended.

| `stop_reason` | Fixture | Expected caller action |
| --- | --- | --- |
| `max_tokens` | No `text` block | Raise the limit and resend |
| `refusal` | Claude declined, no valid letter | Optionally retry on another model |
| Anything else | Text such as `Option C` | Resend, or report the failure |

The first row guards against a limit that is too small. Thinking tokens are counted against `max_tokens`, so the request uses a value such as `1024` and not `1`. Ports of this plan check `maxTokens` in the Java and PHP SDKs and `MaxTokens` in C# and Go.